**Q: Since Claude Cowork seems like the big product, shouldn't a legal pilot start there and add the smaller pieces later?**

In most pilots the order runs the opposite way, according to the adoption roadmap in Anthropic's guide "Claude for the legal industry." Skills and plugins come online first because they are low-risk and high-reuse. The Microsoft 365 add-ins come next, extending what the pilot team has built into Word, Excel, PowerPoint and Outlook. Claude Cowork, the desktop application, tends to arrive at the back end of the pilot. The roadmap ties that timing to readiness: the team brings in Cowork when it is prepared to move from single-document work to matter-level work that spans files and apps.